**Pre-flight checklist before defining an outcome in Claude Managed Agents**

An outcome gives a Managed Agents session a target result and a way to measure quality. Five checks are worth making before the first `user.define_outcome` event is sent.

1. **Confirm the platform.** Outcomes belong to Managed Agents, which is in beta under the header `managed-agents-2026-04-01`. The beta is offered on the Claude API, on Claude Platform on AWS, and on Claude Models on Google Cloud (Anthropic managed).

2. **Confirm the agent's model.** It must be one of the supported models: `claude-fable-5-2`, `claude-mythos-5-2`, `claude-fable-5-1`, `claude-mythos-5-1`, `claude-fable-5`, `claude-mythos-5`, `claude-mythos-preview`, `claude-opus-5-6`, `claude-opus-5-5`, `claude-opus-5`, `claude-sonnet-5-6`, `claude-sonnet-5-5`, `claude-sonnet-5`, `claude-haiku-5-5`, `claude-haiku-4-5-20251001`, `claude-opus-4-8`, `claude-opus-4-7`, `claude-opus-4-6`, `claude-sonnet-4-6` or `claude-opus-4-5-20251101`.

3. **Know how data is kept.** Zero data retention (ZDR) does not cover the feature, and the only exception is self-hosted Managed Agents under Legacy ZDR. A session is a stateful resource, so its transcript remains until you delete it.

4. **Have the rubric written.** The rubric is mandatory. It takes the form of a markdown document with per-criterion scoring, for instance a Discount Rate heading followed by the bullet "WACC is calculated with stated assumptions for cost of equity and cost of debt."

5. **Decide on the iteration limit.** The event's `max_iterations` field may be omitted, in which case it is 3. Any value you choose must be 20 or lower.